**Why a slow handler fails deliveries it received**

Suppose a handler receives an `external_storage.failed` event from Anthropic and spends 8 seconds on follow-up work before replying. That delivery attempt counts as failed, because the reply missed the deadline. A prompt reply with a status outside `2xx` fails too, and so does silence. The fix is to send a `2xx` inside 5 seconds and run the lengthy tasks afterward. This is the acknowledgment requirement of organization webhooks, the Claude API beta feature that sends organization events to a registered URL.